# How to screen a miniprotein binder for developability risks

These steps use the developability references in the binder-gauntlet skill's `references/thresholds.md` (anthropics/life-sciences).

1. **Check aggregation.** The listed tools are spatial aggregation propensity (SAP) with the Developability Index, the structure-based Aggrescan3D 2.0, and the sequence-based CamSol, Protein-Sol and NetSolP. TANGO and AGGRESCAN cover β-aggregation. In AGGRESCAN, a hot spot is ≥ 5 consecutive residues with windowed propensity above threshold and no proline. The window is 5 for sequences of ≤ 75 residues and 7 for ≤ 175.

2. **Scan for chemical liabilities.** Asn-Gly is by far the most labile deamidation motif, and Asp-Gly is the most labile isomerisation motif. Rates depend on local flexibility and exposure. The ranking rests on antibody forced-degradation data: Lu et al. (mAbs 2019), with 131 antibodies carrying clinical-stage variable regions tested at low and high pH, and Sydow et al. (PLoS One 2014).

3. **Assess immunogenicity.** The consensus of Jawa et al. (Front Immunol 2020) is that anti-drug antibodies have a T-cell-dependent response as their root cause, whether the driver is aggregates, host-cell proteins, impurities, immune modulation from target engagement or the drug's own sequence. The named HLA-II predictors are NetMHCIIpan 4.x (DTU, academic licence) and IEDB tools.

4. **Read antibody flag sets for orientation only.** They are calibrated on clinical IgGs and do not transfer to other folds. Jain et al. (PNAS 2017) ran 137 clinical-stage mAbs through 12 biophysical assays, and approved mAbs carried the fewest flags. The Therapeutic Antibody Profiler (Raybould et al., PNAS 2019; 242 clinical-stage Fvs) has five guidelines: total CDR length, CDR-vicinity surface-hydrophobicity patches, positive-charge patches, negative-charge patches and Fv charge symmetry.